Teachers using Marco's classroom-polling app complain that being asked to approve it again pulls them out of Zoom and into a browser mid-lesson. Marco wants the approval to happen without leaving Zoom.

In-Client OAuth does this. The Zoom Apps SDK OAuth reference in the Zoom plugin, in Anthropic's knowledge-work-plugins repository, describes it as authorization inside Zoom with no browser redirect, meant for subsequent authorizations. The frontend fetches a `codeChallenge` (the PKCE, or Proof Key for Code Exchange, challenge) and a `state` from the app's backend, listens for `onAuthorized`, and then calls `authorize`:

```javascript
const { codeChallenge, state } = await fetch('/api/auth/challenge').then(r => r.json());

zoomSdk.addEventListener('onAuthorized', async (event) => {
  await fetch('/api/auth/token', {
    method: 'POST',
    headers: { 'Content-Type': 'application/json' },
    body: JSON.stringify({ code: event.code, state: event.state })
  });
});

await zoomSdk.authorize({ codeChallenge, state });
```

The listener posts `event.code` and `event.state` back to Marco's backend.